University administrators are the contact point for questions about a Claude for Education plan account. Anthropic encourages users who have any questions about their account to reach out to their university's administrator or administrators. The Claude for Education administrator is also the person to ask for details of the agreement between Anthropic and the university.